Fast mode support on Claude Models on Google Cloud (Anthropic managed) varies by model:

- Claude Opus 5.5, Claude Fable 5.2 and Claude Mythos 5.2 have it in Messages API requests.
- Claude Opus 5 does not have it here. Its fast mode is limited to the Claude API, in Messages and in Managed Agents.
- Claude Opus 4.6 returns a 400 when sent `speed: "fast"`.
- Every other model is unconfirmed and should be tested first.